An indie studio generates dialogue for the townspeople in its role-playing game. A programmer changes the model from Claude Sonnet 4.6 to `claude-sonnet-5`, and every villager goes silent with a 400 error. The requests still carry a non-default `top_p` and this setting, where N is a token count:

```
thinking: {type: "enabled", budget_tokens: N}
```

Both are rejected. The June 30, 2026 launch of Claude Sonnet 5 brought three behavior changes for migrating code:

1. Manual extended thinking, the setting above, was removed and returned a 400 error. It had already been deprecated on Claude Sonnet 4.6.
2. Setting the sampling parameters `temperature`, `top_p` or `top_k` to non-default values returned a 400 error.
3. Adaptive thinking became on by default.

The programmer deletes the manual thinking setting, drops the custom `top_p`, and retests the dialogue knowing that Claude Sonnet 5 now uses adaptive thinking by default.